Before writing any application code, the builder of a used-camera auction site wants to try a recurring agent job straight from a terminal. The agent and environment IDs are already exported as shell variables.

A single curl request creates a Claude Managed Agents scheduled deployment, which starts a session on each cron firing. It posts JSON to `https://api.anthropic.com/v1/deployments` with four headers: the API key, the API version `2026-10-21`, the required `managed-agents-2026-04-01` beta header and the content type.

```bash
curl -fsSL https://api.anthropic.com/v1/deployments \
  -H "x-api-key: $ANTHROPIC_API_KEY" \
  -H "anthropic-version: 2026-10-21" \
  -H "anthropic-beta: managed-agents-2026-04-01" \
  -H "content-type: application/json" \
  -d @- <<EOF
{
  "name": "Evening listing sweep",
  "agent": "$AGENT_ID",
  "environment_id": "$ENVIRONMENT_ID",
  "async_tools": {"type": "enabled"},
  "initial_events": [
    {"type": "user.message", "content": [{"type": "text", "text": "Look through today's new listings."}]}
  ],
  "schedule": {
    "type": "cron",
    "expression": "0 19 * * *",
    "timezone": "America/New_York"
  }
}
EOF
```

Both IDs go into the body as strings, under `agent` and `environment_id`. The reply is a deployment object with a `depl_` ID.